Fifty-four dollars of input plus $7.75 of output, about $61.75 USD in total, is Anthropic's estimate for the smaller model in its legal summarization cost comparison. The workload is 1,000 sublease agreements, each 300,000 characters long and counted as 108,000 input tokens, with 3,100 output tokens per summary including thinking. Every prompt exceeds 100,000 tokens, so the rates are the long-prompt ones: $0.50 per million input tokens and $2.50 per million output tokens. The model is Claude Haiku 5.5. Treat the figure as approximate, because output length is not fixed across documents or runs.